Of the three entries in a typical Claude API computer use `tools` array, two have a `name` and one does not. The text editor tool is written with a type and a name, and so is the bash tool:

```json
{"type": "text_editor_20250728", "name": "str_replace_based_edit_tool"}
```

```json
{"type": "bash_20250124", "name": "bash"}
```

These are the tools that `claude-opus-5-6` typically uses alongside desktop control. The entry with nothing but a type is the computer use toolset itself:

```json
{"type": "computer_toolset_20260801"}
```